A message thread (beta) is a conversation that the Claude API keeps, so that each later request sends only the new messages. Threads are best-effort and short-lived, and two time limits describe them. An application should plan for a thread to expire 5 minutes after the last response that the API stored. The API also deletes every thread no more than 1 hour after its last use.